`--env` is the `claude mcp add` option that puts environment variables into a stdio MCP (Model Context Protocol) server that Claude Code runs locally. It accepts multiple `KEY=value` pairs, which creates a trap: a server name written directly after `--env` is read as one more pair and rejected. Put at least one other option, such as `--transport stdio`, between `--env` and the name.

```bash
claude mcp add --env KEY=value --transport stdio myserver -- python server.py --port 8080
```